**Called `fork_session()` and the agent never replied. Did it fail?**

Probably not. In the Python Claude Agent SDK (v0.1.51 or later), `fork_session()` only writes a new transcript file copied from the source session and returns its ID as `fork.session_id`. It doesn't run the agent. The fork waits on disk until you resume it with `query()`, passing that ID as the `resume` option.

```python
from claude_agent_sdk import ClaudeAgentOptions, ResultMessage, fork_session, query

fork = fork_session(source_id, directory=DEMO_DIR, title="Worktree CLI names (round 2)")

opts = ClaudeAgentOptions(model="claude-haiku-5-5", cwd=DEMO_DIR, resume=fork.session_id)
async for msg in query(prompt="Give me three more names, but punnier.", options=opts):
    if isinstance(msg, ResultMessage):
        print(msg.result)
```

`source_id` is the original session's ID and `DEMO_DIR` is the project directory. On resume, the agent loads the forked history and continues from there.